**`oversized_image` controls resizing and nothing more**

`oversized_image`, the key within an image block's `transformations` field in the Claude Messages API, has a narrow job: it permits or forbids automatic resizing. Padding, which never discards content, still happens, and so do format conversion and orientation correction. The hard limits are also independent of it. An image over 8,000 px on its longest side is rejected, as is one that exceeds the stricter per-image limit on many-image requests, whether the value is `"downsize"` or `"error"`.